**Q: I'm new to this. When I start a catalog refresh with the Small Business plugin from Anthropic, does Claude begin rewriting my listings right away?**

A: Not yet at that point. The `seo-ai-visibility` skill tells Claude to run its scoring pass across the whole catalog before writing anything, because the store owner needs to see the size of the problem first. The result is a summary of how many products fail each check. The skill's example begins like this:

```
Catalog scan — 412 products

Missing SEO description        318   77%
Missing or duplicate alt text  287   70%
```

Rewriting of titles, descriptions, alt text and SEO fields comes after that catalog-wide scan.